A university lecturer is assembling a reading list on getting several AI models to cooperate on one job, and he wants Anthropic's writing in a sensible order. The opening item is "Building multi-agent systems: When and how to use them," published January 23, 2026, which describes itself as the first in a series of posts on multi-agent systems, meaning architectures where multiple LLM instances run with separate contexts, coordinated through code. Cara Phillips wrote it, with contributions from Paul Chen, Andy Schumeister, Brad Abrams, and Theo Chu.

It covers recognizing single-agent limits, three scenarios where multiple agents excel, and common implementation mistakes. For further readings he can follow the article's own pointers: "Building effective agents" for single-agent patterns, "Effective context engineering for AI agents" for context management strategies, and "How we built our multi-agent research system" for a deep dive into Anthropic's research system.